**Undoing code changes, checking plan limits and more in Claude Code**

Undoing code changes by rewinding a conversation became available in Claude Code on September 29, 2025, through `/rewind`. Seeing plan limits came through `/usage`, searching history through Ctrl-R, and switching thinking through Tab, a setting that carried over between sessions. Subagents could be added dynamically with `--agents`, and VS Code received a new native extension. The `claude config` command was removed at the same time. This set of changes was version 2.0.0.